**Plugins for customers shared with Anthropic**

Joint customers, meaning organizations that use both Anthropic and a partner company, had partner-made plugins to explore by February 24, 2026, the date Anthropic announced its enterprise updates to Cowork. A plugin makes Claude a specialized agent for a role or department. The builders Anthropic named as examples were Tribe AI, Common Room, Apollo, S&P Global, LSEG, and Slack by Salesforce.